**Claude fast mode overloaded or over limit: which status codes?**

Expect a `429` or a `529`. A Claude request sent with `speed: "fast"` returns one of those two errors when it goes beyond any of three things: fast mode's rate limits, its ramp limits, or its capacity.

The rate limit for fast mode is a dedicated one, separate from your standard rate limits. Ramp limits concern sharp increases in fast mode usage, and they can produce a `429` even while you are under your fast mode rate limit. Error handling for fast requests should therefore cover both status codes, `429` and `529`.